An engineer at Anthropic produces small Claude Code demos often and would like a nightly job that pushes each finished one into anthropics/claude-code-playground with no human step. It would save her a few minutes per demo.

The GitHub repository's `CLAUDE.md`, which sets Claude's working rules there, forbids this. It says: "Never add a workflow, hook, script or scheduled task that publishes entries automatically." A nightly job is a scheduled task, so her idea falls under the ban, and so would the same automation built as a workflow, hook or script.

The file gives one route for adding an entry, meaning a shared setup, skill or demo: open a pull request, which a maintainer reviews before it merges. The README adds that outside contributions are not accepted yet, and pull requests from outside Anthropic may be closed without review.